OSS Scanner, the no-cost scanning service that Anthropic announced on Oct 8, 2026, is limited to eligible open-source projects. Eligibility is decided case by case. The projects the service is meant for are those with a critical impact on infrastructure and user security, and core maintainers of projects that are eligible can enroll them.